**Quality control for single-cell RNA-seq data with Claude**

Researchers who process single-cell data with Claude for Life Sciences can have Claude carry out quality control (QC) on a single-cell RNA-seq dataset according to scverse best practices. That ability is added by a skill, and its name is `single-cell-rna-qc`. It is the one to use when the task is QC for this type of data.